Aisha has just saved `HTTPS_PROXY` and `NODE_EXTRA_CA_CERTS` in the `env` block of `~/.claude/settings.json` on the Linux server where she maintains a billing service. Her SSH session in Claude Desktop is still open and shows `Claude Code on <host> couldn’t verify the API connection’s certificate` from earlier. She wonders what to try first.

There is an order to follow after adding proxy or CA variables:

1. Resend the message to Claude.
2. If it still fails, start a new session.
3. If the new session fails too, check whether another file on the remote machine sets a proxy or CA variable.

The third check exists because another file's value can take precedence over the one in `settings.json`. Running `ssh devbox env` on her computer, with her own host in place of `devbox`, lists the remote machine's environment variables.